Only the newest [GOAL] line in the claims ledger counts, and lines are numbered in file order. A judge returning to a previously proved goal therefore writes it again, after any other [GOAL] line, as "PROVED: [GOAL] …", citing the old entry as "entry N" or "#N". Its certifications follow as [AUDIT] lines that name the verify query's locator (such as round3_q2) and cite the new number: if the ledger ends at entry 23 and the goal is the block's second line, that is entry 25. Citing the old entry means one [AUDIT] line is enough; without that citation, two from separate queries are required. This procedure belongs to `/math-proof:siege` in Anthropic's math-proof plugin.